A craft soda maker uploads a photo of a can held in front of a painted wall with lettering. In the generated video, words from the label appear again, floating over the scene like a caption.

The QuickDesign skill, found in the anthropics/claude-plugins-community repository, covers this case. According to the skill, when a reference image contains text, such as signage, product packaging or a mural with words, Seedance 2.0 reference-to-video (R2V) sometimes redraws the extracted text as a caption-style overlay. It does not happen every time, but the skill's fix is to add one explicit pin to the prompt:

```
Only the text that exists in @Image1 itself — no additional text overlays.
```

The pin goes in addition to the standard line, not in place of it:

```
No music score. No subtitles or on-screen text.
```